**`ant apply` for Claude Managed Agents definitions**

`ant apply` is the CLI command that syncs agent and environment definition files to Claude Managed Agents. An agent (tools, skills, model, system prompt) and an environment (the sandbox config) are version-controlled definitions written as files:

```sh
ant apply agents/<name>.md environments/<name>.yaml
```

The command asks before creating, and running it again after an edit updates the resources. The resulting IDs land in `claude-lock.json`. An `ant` older than 2.18.0 should be upgraded first.